Keeping up is the hard part for Jun, who hosts a short podcast on digital assets. For each episode he needs to know what just happened, which themes people are talking about, and what is scheduled in the wider economy.

CoinMarketCap MCP, available as the CoinMarketCap plugin in the Claude marketplace, provides three kinds of information that line up with those needs. Its listing says users can stay informed with the latest crypto news, trending narratives and upcoming macro events. The news covers Jun's first need, the trending narratives his second, and the upcoming macro events his third. Since one plugin carries all three, Jun can add CoinMarketCap to Claude from its marketplace listing and does not have to look for a separate add-on for each kind of information.